**Checklist: what a person gains with `roles/claude.admin`**

Before granting the Claude Admin role on a Google Cloud project that uses Claude Models on Google Cloud (Anthropic managed), review these abilities. It is the only predefined IAM role that carries them.

**Reading flagged conversations.** `complianceReviewItems.get` authorizes `GET /v1/compliance/review/items/{id}`, which exposes the prompts and responses of flagged messages. The reach is every workspace in the organization.
- Is organization-wide visibility of that content acceptable for this person?
- Are Data Access logs on? These reads are recorded there, and the logs stay off until someone enables them.

**Closing Safety Cases.** `complianceReviewCases.update` authorizes `POST /v1/compliance/review/cases/{id}/respond` in the Safety Cases API. Sending a response closes the case.
- Does the person know that a response closes the case?
- Google Cloud writes this call to Admin Activity audit logs.

**Managing encryption key registrations.** Five permissions cover the organization's registered keys:

| Action | Route | Permission |
| --- | --- | --- |
| Create | `POST /v1/organizations/external_keys` | `externalKeys.create` |
| List | `GET /v1/organizations/external_keys` | `externalKeys.list` |
| Read one | `GET /v1/organizations/external_keys/{external_key_id}` | `externalKeys.get` |
| Change | `POST /v1/organizations/external_keys/{external_key_id}` | `externalKeys.update` |
| Remove | `DELETE /v1/organizations/external_keys/{external_key_id}` | `externalKeys.delete` |

- Should this person be able to alter or remove a registration? The role grants all five permissions together.

Someone who needs none of these abilities, no usage or cost reports, and only works with workspace resources is covered by `roles/claude.user` or, for reading alone, `roles/claude.viewer`.